**Self-hosted memory sync: direction, timing and delay**

Memory sync in self-hosted Claude Managed Agents moves data both ways. `EnvironmentWorker` (Python, TypeScript or Go SDK) writes remote changes to local disk and uploads the files the agent changed. It does so after tool calls, and no more than once per sync interval, which defaults to 15 s. The consequence for a shared store is a delay: a second running self-hosted session sees a change only after both sessions have synced, typically well under a minute. Cloud sessions see one another's changes almost immediately.